# Decision Guide: Code Grader, Model Grader, or Both?

The Claude Academy course "Claude with Google Cloud's Vertex AI" uses two graders when evaluating prompts that generate Python, JSON or regex output. A code grader tries to parse the output programmatically, and a model grader has a model assess the response. These questions help you place each one.

**Does the model under evaluation generate code?** If so, confirming that the response makes sense is insufficient. You also need to verify valid syntax and correct format, which is the purpose of code-based grading.

**Which concern are you checking?**

- Whether the response is only the requested code type, with no explanation (Format): use the code grader.
- Whether the code parses (Valid Syntax): use the code grader.
- Whether the response addresses the request accurately (Task Following): use the model grader.
- A comprehensive evaluation: use both.

**How should the two scores merge?** A simple method is to average them in Python inside `run_test_case`, the course's function that handles one test case. In the code below, `grade_by_model` is the model grader, whose result holds a `"score"` entry, and `grade_syntax` is the code grader.

```python
model_grade = grade_by_model(test_case, output)
model_score = model_grade["score"]
syntax_score = grade_syntax(output, test_case)

score = (model_score + syntax_score) / 2
```

**Is an even split right for you?** Dividing the sum by 2 gives content quality and technical correctness equal weight. Keep it when both matter equally. When one of them matters more for your use case, change the weights to favor `model_score` for content quality or `syntax_score` for technical correctness.